Task 4 (Chart Generation) of the initiating-coverage skill in Anthropic's financial-services repository delivers exactly one file, a zip archive:

```
[Company]_Charts_[Date].zip
```

Inside are all 25-35 chart files and an index called `chart_index.txt`. The chart files follow the naming pattern `chart_01_description.png`, `chart_02_description.png` and so on. The skill tells Claude to provide nothing alongside the archive: no completion summaries, no separate chart lists and no extra documents.